**Decision guide: when an eval result looks strange**

The audit guide in Anthropic's eval-audit-and-sweep skill (repository anthropics/cwc-workshops) holds that highly surprising eval results are usually eval bugs and not discoveries about the model, and that an hour of early auditing routinely spares days of chasing phantom differences. Several of its checks can be matched to a situation.

**Nobody has confirmed that the eval works.** Consider one end-to-end run on the cheapest available model, or look for results from earlier trials, before auditing further. The guide notes that a surprising number of eval-quality discussions concern code that does not currently run.

**A task has a 0% pass rate across all models.** Suspect the task first, since this pattern more often means a broken task than a hard one. Check that the task ships with at least one worked solution or gold answer, and run that reference through the grader to see whether it passes. A task with no known passing answer may be unsolvable as posed.

**Accuracy may be capped by the labels.** Sample ten or so tasks and re-derive the expected answers independently. Public benchmarks routinely ship with a non-trivial fraction of wrong or arguable labels, and such labels put a ceiling on measurable accuracy that has nothing to do with the model.

**A trivial baseline does well.** Look for annotation artifacts, meaning surface patterns that reveal the answer, such as question length, keywords or the order of multiple-choice options. When a no-op or majority-class baseline scores well above chance, the eval is at least partly measuring the artifact.